An enablement manager at a software company likes that employees build their own custom skills for Claude. She is less happy when an untested one reaches the whole company. She wants everyone to experiment, team leads to pass work to their teams, and only her own staff to distribute to all.

Custom roles on Claude Enterprise plans split this into four capabilities:

- Create skills: create or upload custom skills.
- Share skills and plugins with org members: share with specific people in the organization.
- Share skills and plugins with groups: share with a group in the organization.
- Share skills with the full organization: share skills with everyone at once.

She can ask for Create skills in the general role, group sharing in the leads' role, and full-organization sharing in her staff's role. These roles apply to members set to "Custom."